A security analyst at a retailer already watches company activity through a set of established tools and would prefer not to check a separate dashboard for an AI assistant. Claude Enterprise offers four visibility and logging features for this purpose: audit logs, a Compliance API, OpenTelemetry, and an Analytics API. According to Anthropic, this visibility data feeds the tools a security team already runs, namely DLP (data loss prevention), SIEM (security information and event management), and monitoring tools. For the analyst, that means information about Claude usage can go into the systems the team uses today. Anthropic notes that audit logs are currently available on Claude Enterprise only.